Omitting `anthropic-beta: admin-ip-allowlist-2026-10-22` from a Claude Admin API IP allowlist request returns 404. So does an access token lacking `org:admin`, a credential for the wrong organization type, or an individual Claude Console account. Workspace-scoped credentials, those made for a parent organization, and absent or invalid ones produce 401. When an Enterprise Admin API key is missing its scope, or the linked account's role has no authority over the allowlist, the status is 403. These beta endpoints are unavailable where a cloud platform manages the organization, which shows as 403 or 404.